The Connectors API is a beta part of the Claude API that is available to Claude Enterprise organizations only. It includes Get Connector Request Block, the endpoint that retrieves the block stopping an organization's members from asking for one directory connector. Two groups cannot use the Connectors API: Claude Platform (Claude Console) organizations, and organizations with HIPAA readiness enabled. Eligible organizations call Get Connector Request Block with the beta header `anthropic-beta: ce-connectors-2026-09-16`.